`open` and `show` are what a Zoom Virtual Agent host app uses to start or show an engagement, the fourth step in the lifecycle described by the virtual-agent skill of the Zoom plugin for Claude. They follow a third step with its own order: the app waits until the Zoom Campaign SDK (`zcc-sdk.js`) is ready and only then registers its event callbacks.